Pure translation, meaning the conversion of text from one language into another and nothing more, often falls short of effective communication. Reaching an audience often requires cultural and regional awareness as well. Developers building multilingual features with Claude should therefore consider cultural context as part of the work, next to the other two best practices of giving clear language context and using native scripts.